**Q: New to this. If our Enterprise org has the HIPAA configuration, where do Claude Code sessions actually live, and who cleans them up?**

It depends on the kind of session. Local sessions, meaning Claude Code (local mode) in the terminal or the Code tab of Claude Desktop, and Cowork (local mode) in Claude Desktop, store session data on each developer's computer. Your organization is responsible for securing and deleting that data. Cloud sessions are stored on Anthropic's servers. Remote Control transcripts are kept in both places: on Anthropic's servers and on the computer. Cloud sessions and Remote Control are available only under the unified HIPAA configuration, after an Owner turns them on.